**Q: The general Zoom dashboard scope feels wider than what my app needs. Are there smaller ones that cover just one area?**

There are six. Alongside the broad `dashboard:read:admin` and `dashboard:master`, the classic OAuth scopes reference in the Zoom plugin for Claude (anthropics/knowledge-work-plugins) lists these narrower admin read scopes for Dashboard data:

- `dashboard_crc:read:admin` covers CRC usage statistics.
- `dashboard_home:read:admin` covers an overview of Meetings and Zoom Rooms usage statistics.
- `dashboard_im:read:admin` covers team chat message statistics.
- `dashboard_meetings:read:admin` covers meetings information.
- `dashboard_webinars:read:admin` covers webinar information.
- `dashboard_zr:read:admin` covers Zoom Room usage statistics and information.

Each narrow scope puts an underscore and an area name after `dashboard` and ends in `:read:admin`.